Dana, a contractor writing infrastructure code for a small publisher, needs to know the minimum she must fill in to let an outside identity obtain Anthropic access tokens.

She is writing an `anthropic_federation_rule`, the resource in the Anthropic Terraform provider (public beta) that binds an external OIDC identity to Anthropic. Five arguments are required: `issuer_id`, `match`, `name`, `oauth_scope` and `target`. Five more are optional: `applies_to_all_workspaces`, `deletion_protection`, `description` (free text), `token_lifetime_seconds` and `workspace_id`. One optional argument has a condition: `workspace_id` is required unless `applies_to_all_workspaces` is `true`. A small rule with placeholder IDs looks like this:

```terraform
resource "anthropic_federation_rule" "example_federation_rule" {
  issuer_id = "fdis_01SDCCSbTxrXDpWc1phhtcfK"
  match = {
    claims = {
      repository_id = "123456789"
    }
  }
  name        = "prod-deploy-pipeline"
  oauth_scope = "workspace:developer"
  target = {
    service_account = { service_account_id = "svac_01SDCCSbTxrXDpWc1phhtcfK" }
  }
  workspace_id = "wrkspc_01AbCdEfGhJkLmNpQrStUvWx"
}
```